Filtering tasks by person, date or kind requires the tracker's own parameters. Anthropic's enterprise-search plugin converts `from:sarah` into `assignee_any` or `created_by_any`, and it translates `after:2025-01-01` and `type:milestone` into these:

```
modified_on_after: "2025-01-01"
resource_subtype: "milestone"
```

The underlying task search passes `text` and `workspace`. A status question adds `completed: false`, while a "my tasks" question adds `assignee_any: "me"`. All of this is how the plugin's search-strategy skill translates queries for `~~project tracker`, its placeholder for the connected project tracker.